To authenticate with a Model Context Protocol (MCP) server over OAuth, Claude Code has to locate the authorization server. A change on March 26, 2026, in Claude Code 2.1.85, settled how that lookup was done: MCP OAuth began following Protected Resource Metadata discovery, the mechanism identified as RFC 9728.